**How an EKS pod is identified in a Claude API federation exchange**

A pod running as the service account `inference-worker` in the namespace `inference` is identified as `system:serviceaccount:inference:inference-worker`. That string is the `sub` claim, built on the pattern `system:serviceaccount:<namespace>:<service-account-name>`. The namespace and the service account's name and uid also appear under `kubernetes.io`. The signer, recorded in `iss`, is the cluster's OIDC issuer, and `aud` is `["https://api.anthropic.com"]`. Together with `exp`, `iat` and `jti`, these claims make up the JSON Web Token that Workload Identity Federation on EKS exchanges: the projected service-account token.